**Choosing a Zoom Phone tag by task**

For device work, a Zoom developer can look under Provision Templates, Firmware Update Rules, Device Line Keys or Phone Devices. Routing calls points to IVR, Auto Receptionists, Routing Rules, Call Handling, Call Queues and Group Call Pickup. Text and fax work falls under Fax, SMS, SMS Consent and SMS Campaign, and emergency services under Emergency Service Locations and Emergency Addresses. Separate groups exist for Dashboard, Reports, Voicemails, Recordings and Zoom Rooms. All of these are tags, or named operation groups, of the Zoom Phone API as inventoried in the Zoom plugin's `phone.md`.